To keep things tidy, a lab automation engineer put every field from each instrument row into one flat object: sample name, well, device and reading side by side. A colleague reviewing the files says they will not conform to the standard, and he wants to know what is wrong with a simple layout.

The instrument-data-to-allotrope skill in the Bio-Research plugin (anthropics/knowledge-work-plugins) has a field classification guide that marks nested document structure as critical. It describes "flattening" as a common mistake in Allotrope Simple Model (ASM) output: placing fields directly onto measurement documents when they should be wrapped in nested structures. The guide names two consequences. Flattening breaks schema compliance, and it loses semantic context.

The engineer's fix is to move sample details into `sample document` and instrument settings into `device control aggregate document`. The skill's validator checks for flattened fields:

```bash
python scripts/validate_asm.py output.json --reference known_good.json
```